An unsupported request in Zoom's Windows Meeting SDK returns a different number depending on what lacks support. If it is the current meeting that cannot provide the requested feature, the code is 20, `SDKERR_MEETING_DONT_SUPPORT_FEATURE`. If the current operating system doesn't support a setting, the code is 25, `SDKERR_SETTING_OS_DONT_SUPPORT`. The Zoom plugin's error table also assigns 26 to disabled email login, named `SDKERR_EMAIL_LOGIN_IS_DISABLED`, and 19 to a new privilege that cannot be assigned to a user, named `SDKERR_FAIL_ASSIGN_USER_PRIVILEGE`.